Kwame is porting his identity team's admin tooling to Go. He wants to retire an old entry from the organization's Anthropic setup, types `.Delete` out of habit, and the code does not compile.

He is working with `client.Beta.Organization.Federation` in the Anthropic Go SDK, which has two beta sub-services. `Issuers` handles federation issuers under /v1/organizations/federation_issuers, and `Rules` handles federation rules under /v1/organizations/federation_rules. Both expose the same five methods: `New`, `Get`, `Update`, `List` and `Archive`. `Archive` appears where a `Delete` method might be expected, so that is the method Kwame needs. For an issuer, with `client` as the SDK client and `ctx` as a `context.Context`:

```go
var body anthropic.BetaOrganizationFederationIssuerArchiveParams
issuer, err := client.Beta.Organization.Federation.Issuers.Archive(ctx, federationIssuerID, body)
```